The Privacy Policy, the Data Processing Addendum, and the Help Center articles are the three places where Anthropic explains how it handles personal data. Anthropic points to all three when it describes its approach to GDPR (the General Data Protection Regulation) and related issues. Together they accompany the company's short statement that it approaches data privacy and security holistically.